Enabling single sign-on (SSO) for a Claude organization doesn't take away an employee's earlier Free, Pro, Team, Max or Ultra account on the verified company domain, provided the employee is added to the SSO application. Such a user may close the personal account and bring what can move, or keep it alongside the Team or Enterprise plan account. Switching from one to the other is done by clicking the profile icon with their initials in the bottom left corner.